Oil and gas, power and renewables, supply chain, energy transition and macro are the subject areas covered by Rystad Energy's analytics library. Across them, the library contains forecasts, data commentary, market insights and research reports. Claude reaches this collection through the Ask Analytics connector, which is listed on the Claude marketplace.